A 400 error on Claude Platform on AWS can come from choosing an inference geography on a model older than Claude 4.6. For instance, a request to `claude-haiku-4-5` fails this way if it carries `inference_geo`, the parameter for pinning inference location. Support for `inference_geo` starts with Claude 4.6 models and includes later ones such as `claude-opus-5-6`.